**Q: Which choices in Enterprise Frontier Safeguards setup on Claude Platform have no undo button? I want sign-off on those first.**

Get sign-off on three: linking an organization to your company, selecting **Customer use** for an organization, and accepting the terms. Your company can't reverse any of these on its own during or after Enterprise Frontier Safeguards (EFS, in beta) setup on Claude Platform. Plan the setup before you start the Verification Portal's prompts: decide whether to accept the terms, how each organization is really used, and which organizations to link or create. Also learn what getting access changes for your linked organizations before you accept. **Customer use** deserves particular care, because the data retention exemption from the application covers only internal use organizations.